**Update a Memory Store on Google Cloud, Anthropic managed (beta)**

On Google Cloud (Anthropic managed), the beta Update a Memory Store endpoint of the Claude API is reached at `claude.googleapis.com`. The URL contains the Google Cloud project, the `global` location, the workspace ID and the ID of the memory store, a named container for agent memories. The bearer token comes from `gcloud`.

```bash
curl https://claude.googleapis.com/v1/projects/$ANTHROPIC_GOOGLE_CLOUD_PROJECT/locations/global/workspaces/$ANTHROPIC_GOOGLE_CLOUD_WORKSPACE_ID/invoke/v1/memory_stores/$MEMORY_STORE_ID \
    -H 'Content-Type: application/json' \
    -H 'anthropic-version: 2026-10-21' \
    -H 'anthropic-beta: agent-memory-2026-07-22' \
    -H "Authorization: Bearer $(gcloud auth application-default print-access-token)" \
    -d '{}'
```